**A sunset illustration, answered in words**

Given a flat-design picture of a sunset and the question "What is in the above image?", `claude-opus-5-6` replied in Anthropic's example with a written account of the sky, sun, birds, mountains and water. The request counted 1030 `input_tokens`, and the reply counted 350 `output_tokens`. The description came back as a `text` block in the `content` of an `assistant` message. That layout is the standard Claude Messages API response, the same one returned for a text-only prompt such as "Hello, Claude".